The guest policy is the Claude Tag setting for what Claude does while a Slack guest is present in a channel. Changing it can end Claude's running sessions, and a settings sync from version control can make that change like any other update. A guest policy change is therefore one of the things to check for among the pending differences before syncing. The Claude Tag API, which carries out the sync, is a beta available to Claude Enterprise organizations only.